A biostatistician is drafting the analysis plan for a Phase 3 trial of a drug intended only for children. She wonders whether she has to say anything about breaking the results down by age when every participant is a child.

She does. She is working from `FDA-Clinical-Protocol-Template.md`, an asset of the clinical-trial-protocol skill in Anthropic's anthropics/healthcare GitHub repository and a suggested format for NIH-funded Phase 2 and 3 IND/IDE trials. Its Section 9.4.7, Sub-Group Analyses, asks how the primary endpoint will be analyzed by age, sex, race/ethnicity or other demographic characteristics, and asks the same for secondary endpoints. Where such analyses are not warranted, the protocol must justify why, and the template's example is a "study intervention only for use in men or children." She writes either the planned breakdowns or that justification, once for the primary endpoint and once for the secondary endpoints.